**Q: I'm enabling `network.tlsTerminate` in srt on Windows. I still have to run `srt-win user trust-ca` first so the sandbox user trusts the proxy's certificate, right?**

No, that step is not required. On Windows, the Anthropic Sandbox Runtime (srt) setting `network.tlsTerminate` does not need the MITM CA (the man-in-the-middle certificate authority used for TLS termination) in the sandbox user's certificate store. Only Schannel clients read that store, and they do not run inside the sandbox.

The `srt-win user trust-ca` command and its library counterpart `windowsTrustCa()` remain available, but `initialize()` no longer checks for them. Clients that bring their own TLS stack, such as Node and Python, get their trust from a bundle that srt passes in through environment variables. Windows support in srt is labelled alpha.